Having inherited a Zoom integration from a colleague who left, Henrik wants to confirm from code which notifications the app is signed up to receive.

According to the meeting-details-with-events guide in the partner-built Zoom plugin for Claude (anthropics/knowledge-work-plugins repository), Zoom event subscriptions are configured at app creation time in the Marketplace portal. Their status, however, can be verified through the API. A request to `https://api.zoom.us/v2/webhooks` with an `Authorization: Bearer` header carrying the access token lists the app's webhook subscriptions:

```javascript
const response = await fetch(
  'https://api.zoom.us/v2/webhooks',
  {
    headers: { 'Authorization': `Bearer ${accessToken}` }
  }
);

const webhooks = await response.json();
console.log('Active webhooks:', webhooks);
```

Henrik uses this call to check what exists. To add a subscription, he goes to his app's Event Subscriptions page in the portal, the route the guide recommends for most apps.